**Q: I typed a follow-up into the box at the bottom of `claude agents`, thinking it would go to my running task, and a second row appeared. What happened?**

You launched another session. The input in Claude Code's agent view (research preview) dispatches new work, so every prompt you enter there starts its own background session. A second prompt runs in parallel beside the first and is never delivered to it as a follow-up.

To answer an existing session, select its row, press `Space` to open the peek panel, and reply there, or press `Enter` on the row to attach to the full conversation.

Keep usage in mind too. Each session draws on your subscription quota independently, which matters before you dispatch many at once.